`workflows.predefined_agents` is the list that supplies ready-made agents to a dynamic workflow run in Claude Managed Agents (beta). A run is work carried out by a workflow that the session's agent writes, and every thread in it runs one of two kinds of agent: an entry from this list, or an agent defined by the workflow itself. If no list is given, all of the run's agents are defined by the workflow. A thread is a context-isolated event stream, and the server creates the run's session threads whenever the workflow needs them.